**Waiting on an answer before launch**

Launch is approaching, and it's unclear whether your Claude-based feature reliably limits what customers can instruct or receive. The step to take ahead of going live is to reach out to your Anthropic account team with an account of customer inputs, what customers are shown, and the way the limit is enforced. While the question is open, Claude Platform has you handle the feature as the kind with open-ended instructions and output, a promptable offering.